**Q: I'm going through the Evernote plugin for Claude before I set it up. What are the exact names of its search tools?**

The Evernote plugin's listing in the Claude marketplace shows six tools for searching: `search_notes`, `search_notebooks`, `search_spaces`, `search_tags`, `search_tasks` and `semantic_search`. Five of them begin with `search_` and are named for a kind of Evernote item, namely notes, notebooks, Spaces, tags and tasks. The sixth name, `semantic_search`, echoes the listing's description of semantic search, which surfaces notes by what they are about even when you can't remember the words you used.